A link on a real-estate listings site opens the floor plan in a new tab. Wen, who builds the browser harness that Claude operates, logs every window that flashes open and plans to forward the whole log, page titles included.

The Claude Messages API wants something narrower. In the `browser_state` block of a `tool_result`, a `tab_opened` state change reports a tab that this call opened and that remains open at the end of the call. It is the creation delta of the `tabs` inventory, not an event log, so a tab that opened and closed within the call does not qualify. The entry carries only `tab_id`. The `title` and `url` live on the `tabs` entry, which must have the same `tab_id`.

```json
{
  "type": "browser_state",
  "tabs": [
    {"tab_id": "t1", "title": "Listing", "url": "https://example.com/12"},
    {"tab_id": "t2", "title": "Floor plan", "url": "https://example.com/12/plan", "active": true}
  ],
  "state_changes": [{"type": "tab_opened", "tab_id": "t2"}]
}
```